**If my authorization request for Claude sign-in asks for nothing but `openid`, which claims do I go without?**

You get an ID token, but it has no `email` and no `name`. With signing in with Claude, a Beta Service, those claims depend on what the authorization request includes:

- `email`, the address on the person's Claude account, is present only with the `email` scope.
- `name`, the full name on the account, needs the `profile` scope and appears only when the account has a name.
- `nonce` repeats the value that you sent in the authorization request and is absent if you sent none.

Requesting `openid email profile` covers the first two, though your code should still handle an account with no name. If you send a `nonce`, check it.